Token-threshold compaction and on-demand compaction are two forms of the Claude API's compaction feature, the server-side edit that summarizes a conversation and continues. Anthropic's docs prefer the on-demand form to the token-threshold form. That preference is conditional: it applies where the platform offers on-demand compaction, and Anthropic's Compaction documentation gives the current status and the list of platforms.